**Questions and Answers: Outcome Benchmarks for Claude Ticket Routing**

These benchmarks describe support outcomes, so they apply whether Claude or a non-LLM system routes the tickets.

*How often should a ticket need a second assignment?*
Fewer than 10 percent of tickets should be reassigned after initial routing, and the best systems hold this rerouting rate to 5 percent or less. Escalation to a higher support tier has a separate target: under 20 percent, with best-in-class operations at 10 percent or below. Low values on either often indicate accurate first routing.

*How many tickets should close in the first interaction?*
First-contact resolution usually benchmarks at 70–75 percent, while top performers reach 80 percent or higher.

*What is a reasonable time to resolve a ticket?*
Average handling time, measured from start to finish, depends heavily on industry and complexity. For non-critical issues, many organizations aim for less than 24 hours.

*Which satisfaction score counts as success?*
Aim for customer satisfaction (CSAT) of at least 90 percent, often gathered through post-interaction surveys. Top performers frequently reach 95 percent or more.

*What gains should appear in workload and cost?*
After the new routing goes live, aim for agents to resolve 10–20 percent more tickets per day or hour. Many organizations also target a 10–15 percent cut in the average cost to resolve a ticket.

*What about requests that never become tickets?*
The self-service deflection rate is the percentage of potential tickets solved through self-service before they reach routing. Aim for 20 to 30 percent; 40 percent or higher marks top performance and effective pre-routing triage.